**`client.beta.sessions.threads.archive` (Claude Managed Agents, Python SDK)**

`client.beta.sessions.threads.archive` archives one session thread in Claude Managed Agents, a beta feature that uses the `managed-agents-2026-04-01` header. A session thread is where a single agent of a multiagent session does its work. The call is optional and is meant for a thread that has completed its work. It releases the place the thread held under the session's limit of 25 child threads. The returned object exposes `status` and `archived_at`.

```python
archived = client.beta.sessions.threads.archive(thread.id, session_id=session.id)
print(archived.status, archived.archived_at)
```